An independent record label's royalty tool tells its agent to "open /streams.csv and total the plays per artist." The agent looks at that location and finds nothing, even though the session was created with this resource:

```ts
{ type: "file", file_id: file.id, mount_path: "/streams.csv" }
```

The TypeScript is correct; the prompt is what needs to change. In Claude Managed Agents (beta), the `mount_path` of a file resource, meaning an uploaded file attached to a session, is rooted under `/mnt/session/uploads/`. The leading slash does not refer to the root of the container. The value above therefore places the file at `/mnt/session/uploads/streams.csv`.

Any prompt that directs the agent to the file should spell out the full location: "open /mnt/session/uploads/streams.csv and total the plays per artist." This layout is for cloud containers, since self-hosted sandboxes mount resources differently.